**Q: My script has nobody watching the terminal. Am I required to print messages from the Claude Agent SDK as they stream in?**

Printing on arrival is optional. When live output isn't useful, gather the messages inside the `query` loop and go through them once the loop has ended, which happens when Claude finishes the task or hits an error. You still iterate over `query`, but you store each message rather than display it. The approach applies to either SDK language, and this is the Python version:

```python
import asyncio
from claude_agent_sdk import query, ClaudeAgentOptions, ResultMessage


async def main():
    messages = []
    async for message in query(
        prompt="Review utils.py for bugs that would cause crashes. Fix any issues you find.",
        options=ClaudeAgentOptions(
            allowed_tools=["Read", "Glob"],
            permission_mode="acceptEdits",
        ),
    ):
        messages.append(message)

    for message in messages:
        if isinstance(message, ResultMessage):
            print(f"Done: {message.subtype}")


asyncio.run(main())
```